For tracking projects, Anthropic's Legal Productivity Plugin in the knowledge-work-plugins repository names Linear and Asana as other options alongside the server it includes, which is Atlassian (Jira/Confluence). Any MCP server in the category works, since the plugin describes workflows by type of tool instead of by product. The placeholder its files use for this category is `~~project tracker`.